**Apps that show the "How do you want to sign in?" dialog box**

The **How do you want to sign in?** dialog box, which offers **Continue with Claude** for MCP connectors that have the beta Claude sign-in option, is shown on claude.ai and in Claude Desktop. The claude.ai coverage includes use from a phone's browser. The Claude mobile apps never show it, whatever the person's plan. On claude.ai and Claude Desktop, the plan also affects when it appears.